When one particular customer never received a message from a GoHighLevel workflow, the cause needs to be found for that person alone. The same applies when someone never entered the workflow, got stuck partway through, or left it. The Workflow Builder for GoHighLevel plugin, listed in the Claude marketplace, includes a skill that works out the reason in each of these cases: trace-contact.